Three to five business days from sending is the typical window a candidate gets to sign and return an offer, and the deadline goes into the letter as the offer expiration date. The order of steps for the signing link is to upload the .docx to DocuSign, paste the envelope link into its placeholder, and then send the letter. Both fields sit under the Acceptance heading of the offer letter template in job-post-builder, a skill in Anthropic's Small Business plugin.